**Timeline of a live-caption session on Zoom RTMS**

This sequence traces a captioning app built on the examples for Zoom RTMS (Realtime Media Streams) in the Zoom plugin, part of Anthropic's `knowledge-work-plugins` repository.

**The meeting starts.** RTMS is enabled for it, which is the first of the five steps in the plugin's flow.

**The webhook arrives.** An `app.post('/webhook')` handler sees the event `meeting.rtms_started`, takes `server_urls`, `stream_id` and `signature` from the payload, and returns status 200.

**The app connects.** In the flow, the Signaling WebSocket comes first and the Media WebSocket second. The example code opens `server_urls[0]` with the `ws` library and, on `open`, sends JSON holding `type: 'auth'`, `stream_id` and `signature`.

**Media flows.** Live audio, video, transcript, chat and share data begin to arrive. The app handles Zoom's built-in transcript stream like this:

```javascript
function processTranscript(message) {
  const { text, speaker_id, timestamp, is_final } = message;
  if (is_final) {
    saveTranscript({
      speaker: speaker_id,
      text: text,
      timestamp: timestamp
    });
    analyzeWithAI(text);
  } else {
    updateLiveCaption(text);
  }
}
```

Partial segments refresh the caption on screen. Final segments are stored, and the AI analysis, such as pulling out action items, is optional.

**The socket closes.** The plugin's `RTMSClient` class waits `Math.pow(2, this.reconnectAttempts) * 1000` milliseconds before trying again. With the counter starting at 0, consecutive waits are 1, 2, 4, 8 and 16 seconds, and the class stops after 5 attempts.

**The socket reopens.** On `open`, the attempt counter returns to 0 and the client authenticates again.